**I figured the skills and commands I set up for Claude Code only work in the terminal, so I'd have to redo them for the Agent SDK. Right?**

Not so. The Claude Agent SDK picks up skills, commands, and memory automatically, in the same way Claude Code does. It looks in two locations: the `.claude/` directory of your project, and `~/.claude/` in your home directory. That means the skills, commands, and memory you already keep in those places for Claude Code load for an agent built with the Python or TypeScript Agent SDK as well. When you want a new skill or command available to your SDK agent, those same two directories are where it belongs.